**Q: How long does a Claude apps gateway login last, and can I shorten it so revoked access kicks in sooner?**

That is controlled by `ttl_hours`, the session lifetime, in the `session` block of `gateway.yaml`. The AWS example (a working example rather than a supported production deployment) sets it to 8. Bring the number down toward 1 when you want tighter revocation.

```yaml
session:
  jwt_secret: ${GATEWAY_JWT_SECRET}
  ttl_hours: 8
```

The block's other field, `jwt_secret`, is the gateway's JWT signing key. The line above reads it from an environment variable, which is how the ECS track supplies it. If you run on EKS, reference the mounted file with `${file:/secrets/jwt-secret}` instead.